Rising Academies was expanding Rori, its Claude-based math tutor, to more countries at the time of Anthropic's customer case study. It was also developing open-ended lessons that go beyond its core curriculum. Product Manager Owen Henkel said his vision included group chats in which "Rori is one member in a conversation with multiple students."